**Q: Every Anthropic tool I've used so far has both `type` and `name`. What `name` goes on the computer and browser toolsets, and can I disable parts of them?**

Neither takes a `name`. Entries such as `{ "type": "bash_20250124", "name": "bash" }` have one, but the computer use and browser use toolsets on the Claude API are declared without it.

Computer use:

```json
{
  "tools": [{ "type": "computer_toolset_20260801" }]
}
```

Browser use:

```json
{
  "tools": [{ "type": "browser_toolset_20260801" }]
}
```

To disable parts of a toolset, use the entry's `configs` field. On `computer_toolset_20260801`, it turns off individual computer actions. On `browser_toolset_20260801`, it turns off individual member tools, the group that includes `read_page`, `find`, `form_input` and `get_page_text`.